**Troubleshooting: customer-billed requests are refused after a scope change**

*Applies to:* Linked billing (beta) for Claude Platform OAuth apps, where a connection between a customer's Claude organization and one of your user profiles lets you bill Claude API requests to that customer.

**Symptom.** You sent an already linked customer to approve different scopes, for example `billing:attribution offline_access` in place of `billing:attribution`. The code exchange, in which your back end redeems the approval code, failed with a 5xx response. Requests that you bill to this customer are now refused.

**Cause.** An exchange for changed scopes does two jobs. It ends the old connection and its OAuth tokens, and it makes a new connection with a new ID. After a 5xx failure, the old connection might already be gone. Requests billed to the customer stay refused until a new exchange succeeds.

**Fix.**

1. Send the customer to approve again, asking for the new scopes. The flow starts with the pushed authorization request. Should that request fail, do not redirect the customer's browser.
2. When the exchange succeeds, store the connection ID and OAuth tokens that it returns.
3. When the exchange returns `invalid_grant` instead, unlink the customer and have them link again.

**A similar error with a different meaning.** `invalid_grant` also appears with no 5xx failure involved. If a connection already holds `billing:attribution offline_access` and the customer approves those identical scopes, the exchange returns `invalid_grant` and the connection remains exactly as before. Unlinking and relinking is how you get new OAuth tokens in that situation as well.